**Seeing the result after adding or editing a Claude Tag entry**

After a script adds or changes an allow or block entry in a Claude Tag Bundle, it already holds the entry, because both operations return it. Adding is done with `POST /domains`. Editing keeps the same HTTP method and appends the entry's ID, as `POST /domains/{domain_id}`. Both paths follow `https://api.anthropic.com/v1/organizations/claude_tag/bundles/{bundle_id}`. These domain endpoints are part of the Claude Tag API, which is in beta and available only to Claude Enterprise organizations.